After a week of testing, a compliance analyst has three failed controls on her desk, and her director asks how bad each one is. She needs a consistent scale for ranking them.

Step 6 of the `sox-testing` skill, titled Document Control Assessment, supplies one. The skill is part of the finance plugin in Anthropic's knowledge-work-plugins repository, and in this step it tells Claude to classify any identified deficiencies into three categories. A Deficiency means a control does not allow management or employees to prevent or detect misstatements on a timely basis. A Significant Deficiency is less severe than a material weakness but important enough to merit attention by those responsible for oversight. A Material Weakness means a reasonable possibility that a material misstatement will not be prevented or detected on a timely basis.

Qualified financial professionals should review these SOX assessments before use in audit documentation.